**Does a Claude Desktop update end a sign-in to an unlisted Console organization?**

A sign-in to a Claude Console organization that `forceLoginOrgUUID` leaves out survives a Claude Desktop update, unless the administrator's `enforceConsoleSignInOrgList` key is `true`. Users may ask about this because some versions warn them that the sign-in will end. From Claude Desktop 4.23118.0 up to, but not including, 5.11492.0, a user who chose such an organization sees the notice "Your Claude Console sign-in will stop working after a future update".